**Q: The session's events show a processed `user.tool_confirmation` with `result: "allow"`. Isn't that proof enough to run the tool? For context, scripts in our Claude Managed Agents deployment can reach a Claude API access token, and we can't change that yet.**

In your setup it isn't proof. A script able to use an API key, a Claude API access token or a self-hosted worker's cloud credentials can send that confirmation itself, and the TypeScript reference custom tool loop accepts the first processed one from any sender.

Removing the credentials from the scripts' reach is the preferred fix. Until you can, keep your own record: save the user's answer before you send the confirmation. Then execute an `ask` call (one whose `evaluated_permission` requires approval) only if that saved answer allows it.